To end up with a reusable shortcut built from your own clicks, you start from the record icon in the Claude in Chrome extension panel. After clicking it, carry out the task you want Claude to learn, stop the recording once you're done, and then save the result as a shortcut so you can use it later. Claude in Chrome, a Google Chrome extension on paid plans, calls this recording a workflow. The option belongs to the classic side panel and is unavailable in a side panel that runs as a Claude Cowork session.